**Briefing: beta header values on an Anthropic Terraform vault**

*Subject.* The `anthropic_beta_vault` resource in the Anthropic Terraform provider, which is in public beta, manages a vault of credentials for agents to use during sessions. This briefing covers its `betas` argument.

*Where the argument sits.* A vault block accepts three optional arguments. Two of them are `deletion_protection`, a Boolean, and `metadata`, a Map of String. The third is `betas`, a List of String.

*What gets sent.* The `anthropic-beta` header for a vault draws on three places. The value `managed-agents-2026-04-01` is always sent, whatever the configuration lists. The provider has its own `betas`, which are sent too. Entries in the resource's `betas` list go out in addition to both of those, so the list extends the header and does not stand in for the other values.

*Effect of an edit.* When the `betas` list is the only thing that changes, Terraform updates the resource in place. That behavior is stated for a change confined to this list.

*When a value is no longer accepted.* The API may stop accepting a value that the list contains. The documented remedy has two parts, taken in order. Correct the list in the configuration, then run the apply command with the refresh flag set to false:

```shell
terraform apply -refresh=false
```